# FAQ: data and visibility for Claude in Academy

Claude in Academy is the organization setting on Team and Enterprise plans that lets users ask Claude for help inside Claude Academy. These answers describe where the resulting information goes.

**Will a question asked in a lesson show up in my chat history?**
No. Neither Claude Academy nor Claude saves these questions and answers to chat history.

**Does Claude add them to memory or train on them?**
They aren't added to memory, and they aren't used to train models.

**So is nothing retained?**
Something is. Questions and answers are kept for a limited time for safety.

**Can an admin read my questions in an Academy report?**
Organization reports in Claude Academy leave out what users asked Claude, and the CSV download omits it too.

**What do the reports contain?**
They list three kinds of information: the courses each user enrolled in along with their status, the user's email address or Claude account ID, and the dates of enrolling, finishing, and earning a badge.

**Who can change the setting?**
Owners and Primary Owners can, at any time, by clicking the Claude in Academy toggle. "Enable now" turns it on ahead of the default, and clicking "Keep disabled" before December 10, 2026 keeps it off. The toggle is locked for organizations with a HIPAA-ready configuration.

**Is there a record of those changes?**
Yes. Changes to the Claude in Academy setting are recorded by the Compliance API.